**Q: I keep a notes file of prompts and release steps that I paste into Claude Code over and over. At what point should those become something more permanent?**

Two triggers apply, and both lead to a skill, which is a markdown file of knowledge, workflows, or instructions. If you keep typing the same prompt to start a task, save it as a user-invocable skill that you call with a command. If you are pasting the same playbook or multi-step procedure into chat for the third time, capture that procedure as a skill. Skills in Claude Code fit reusable content, reference docs, and repeatable tasks. A `/deploy` skill that runs your deployment checklist is one example, and an API docs skill holding endpoint patterns is another.